**Following the documentation and finding nothing**

A developer setting up an email skill for his brother's landscaping business follows the Gmail connector's instructions exactly, yet his label search comes back blank. The Gmail inbox traps guide in Anthropic's Small Business plugin explains what happened. According to the guide, the connector's own documentation says that label search takes label IDs rather than display names, and it points to `list_labels` to fetch those IDs. The guide reports that doing so returns an empty result.

The failure is silent. No error appears and no warning is raised, so the empty list looks exactly like a label with no mail in it. A skill doing the documented thing concludes that there are no leads and says so. The guide's fix is to search by the label's display name, for example `label:Leads`, instead of an ID such as `label:Label_2`.